**How an MCP server states which notifications it will honor**

Consider a Model Context Protocol (MCP) 2026-07-28 server that accepts the `subscriptions/listen` subscription `listen-1`. It agrees to report changes to its tool list and updates to `file:///project/config.json`. It records those choices in `params.notifications`, setting `toolsListChanged` to `true` and placing the file URI in the `resourceSubscriptions` array, while the subscription ID goes in `params._meta`:

```json
{"jsonrpc": "2.0", "method": "notifications/subscriptions/acknowledged", "params": {"_meta": {"io.modelcontextprotocol/subscriptionId": "listen-1"}, "notifications": {"toolsListChanged": true, "resourceSubscriptions": ["file:///project/config.json"]}}}
```

This message is the subscription acknowledgment, sent with the method `notifications/subscriptions/acknowledged`.